**Starting a fresh Go project on Claude Opus 5.6. What's the least I must send so the model reasons through hard questions?**

Nothing thinking-related at all. Claude Opus 5.6 always thinks, and so do Claude Sonnet 5.6 and Claude Opus 5.5, so a plain Anthropic Go SDK request is enough:

```go
params := anthropic.MessageNewParams{
    Model:     "claude-opus-5-6",
    MaxTokens: 16000,
    Messages: []anthropic.MessageParam{
        anthropic.NewUserMessage(anthropic.NewTextBlock("Plan a three-step database migration.")),
    },
}
```

Adding the adaptive union, `anthropic.ThinkingConfigParamUnion{OfAdaptive: &adaptive}`, is allowed and equivalent to leaving `Thinking` unset. Two settings fail with a 400 on these three models: turning thinking off with `OfDisabled`, and giving it a token budget with `ThinkingConfigParamOfEnabled`. To adjust depth, use `Effort` under `OutputConfig`.